**I thought somebody had to tag @Claude on every single bug report. We get a lot of them. Is there a hands-off way?**

There is, provided the Respond automatically setting is on for the channel. With it on, Claude Tag can act on new reports without a tag. This is called standing work: you send one instruction message, and it keeps applying to later reports. Tell Claude once to handle new bug reports, and it tries to reproduce each one that arrives. For each report, it posts either a draft pull request or an account of what it tried. The repository needs to be connected, and an engineer still decides whether any of those pull requests merges.